# Choosing Where a Recurring Claude Code Task Runs

Claude Code can handle a job automatically on a repeating basis, such as reviewing open pull requests (PRs) each morning, auditing dependencies once a week, or checking for CI failures overnight. There are four ways to set this up, and the deciding question is where you want the task to run.

**Must the task run while your computer is off?** Choose cloud scheduled tasks. They run in the cloud, which is Anthropic-managed by default, and you configure them at claude.ai/code/routines. A schedule is not their only trigger, because API calls and GitHub events can start them too.

**Does it need things that exist on your machine?** Choose desktop scheduled tasks. These run on your own computer through the desktop app, which suits work that needs direct access to local files, tools, or uncommitted changes.

**Is it tied to your repository's automation?** Choose GitHub Actions, which runs the task in your CI pipeline. It fits jobs that respond to repo events like an opened PR, and cron schedules that should live alongside your workflow config.

**Do you only need to poll something for a while as you work?** Choose `/loop`. This command runs in the current CLI session and is best for quick polling while that session is open.

| Option | Location |
| :- | :- |
| Cloud scheduled tasks | Cloud, Anthropic-managed by default |
| Desktop scheduled tasks | Your machine, via the desktop app |
| GitHub Actions | Your CI pipeline |
| `/loop` | The current CLI session |

Both cloud scheduled tasks and GitHub Actions can respond to GitHub events. When either would do, pick GitHub Actions if you want the job in your CI pipeline.